**My second `query()` call doesn't continue the first conversation**

*I call `query()` twice in my Python Agent SDK script and expected the second call to pick up where the first ended. It acts like a fresh start. Bug?*

That's the designed behavior. Each call to `query()` starts a new conversation unless you ask for continuation in `ClaudeAgentOptions`, the configuration object passed as `options`. You do that by setting `continue_conversation=True` or by passing `resume`:

```python
import asyncio
from claude_agent_sdk import query, ClaudeAgentOptions


async def main():
    options = ClaudeAgentOptions(continue_conversation=True)
    async for message in query(prompt="Now add tests", options=options):
        print(message)


asyncio.run(main())
```

If you'd rather not handle this by hand, use the SDK's `ClaudeSDKClient` class, which continues the chat automatically.